A month after setup, a contracts director finds that the approver she listed has left, the liability positions need rethinking, and the team has just connected Slack. Her answers to the `commercial-legal` plugin (Anthropic's claude-for-legal repository) live in the practice profile, a plain text file she can read and edit:

```
~/.claude/plugins/config/claude-for-legal/commercial-legal/CLAUDE.md
```

For a quick change such as a name swap, a new fallback or a revised threshold, she edits the file directly. For larger changes she has three commands:

```
/commercial-legal:cold-start-interview --redo
/commercial-legal:cold-start-interview --redo <section>
/commercial-legal:cold-start-interview --check-integrations
```

The first runs a full re-interview, and the second re-interviews only one part of the profile. The third re-checks what is connected, which is how the plugin notices the new Slack connection without interviewing her again.